`packages` (`Packages` in C# and Go) is the Claude Managed Agents (beta) environment setting that lists packages. In a `limited` environment, listing anything there requires `allow_package_managers`, the setting that opens package manager hosts to the sandbox, to be `true`. The advice differs when the agent installs packages itself while running: leave `allow_package_managers` at `false` and add only the registry hosts it needs to `allowed_hosts`.